Nadia maintains an open-source library, and a contributor has submitted an autonomous helper for its Claude Code plugin. The file says nothing about what the helper may use, and she wonders whether silence means nothing or everything.

It means everything. According to the agent-development skill in Anthropic's plugin-dev toolkit (repository anthropics/claude-plugins-official), the `tools` field in an agent's YAML frontmatter is optional, and an agent that omits it has access to all tools. When present, the field is an array of tool names that restricts the agent to those tools:

```yaml
tools: ["Read", "Write", "Grep", "Bash"]
```

The skill's best practice is to limit tools to the minimum needed, following the principle of least privilege. Nadia asks the contributor to add the field and list only the tools that the agent's job requires.